Mariam leads a small team building a language-learning app. Their features lean on one outside AI platform for several jobs at once: generating text, turning lessons into searchable vectors, producing audio, and making pictures. She uses Claude in her work and wonders whether anything ready-made exists for that platform, which is Together AI.

One option is Together AI Skills, a plugin listed in the Claude marketplace. According to its listing, it provides Agent Skills for the Together AI platform across eight areas: inference, training, embeddings, audio, video, images, function calling, and infrastructure. Mariam's text generation, embeddings, audio and images all fall inside that list.

To get it, she opens claude.com/marketplace/plugins/togetherai-skills, where the page offers an install option and a "View source" link to the plugin's source.